An engineer supporting a legal department, Mei, is asked to look over a contracts plugin and explain what it's made of. She wants a map of the folder before opening files.

In Anthropic's claude-for-legal repository, the Commercial Counsel plugin lives in `commercial-legal/`. This layout omits the contents of `skills/`:

```
commercial-legal/
├── .claude-plugin/plugin.json
├── .mcp.json
├── CLAUDE.md
├── README.md
├── agents/
│   ├── renewal-watcher.md
│   ├── deal-debrief.md
│   └── playbook-monitor.md
├── skills/
└── hooks/hooks.json
```

`CLAUDE.md` is the team practice profile, written by the cold-start interview and edited by the user. `.mcp.json` configures the connectors for Ironclad, DocuSign, Slack and Google Drive. The `agents/` folder has three files, one for each scheduled agent: `renewal-watcher.md`, `deal-debrief.md` and `playbook-monitor.md`. The `skills/` folder holds the plugin's skills, such as NDA review and renewal tracking.